**I need to fake a Claude API stream for local development. What should my mock emit for one thinking block?**

Open the block empty, send `thinking_delta` events, send a single `signature_delta`, then close it:

```sse
event: content_block_start
data: {"type":"content_block_start","index":0,"content_block":{"type":"thinking","thinking":"","signature":""}}

event: content_block_delta
data: {"type":"content_block_delta","index":0,"delta":{"type":"thinking_delta","thinking":"Compare both orders, then add tax."}}

event: content_block_delta
data: {"type":"content_block_delta","index":0,"delta":{"type":"signature_delta","signature":"EqQBCgIYAhIM1gbcDa9GJwZA2b..."}}

event: content_block_stop
data: {"type":"content_block_stop","index":0}
```

Both delta kinds ride inside `content_block_delta`; the `type` within `delta` distinguishes them. This sample reflects `display: "summarized"`, and a real block can contain several `thinking_delta` events. In the code that consumes real streams, assemble the final message with the SDK's helper, which keeps each block's signature so that the block can be sent back later.